**AWS keys that come in three parts**

A cloud engineer has AWS keys made of an ID, a secret, and a session token. He wants Claude Code sessions to use them through the self-hosted Agent Proxy and begins creating a separate file for each part.

One value is enough. For an AWS SigV4 credential with a secret reference, where claude.ai stores `secret:<id>` and the proxy reads the value its secrets file entry names, the value is the whole credential as one line of JSON. It holds `access_key_id` and `secret_access_key`, plus `session_token` if the credential has one:

```json
{"access_key_id":"<id>","secret_access_key":"<secret>","session_token":"<token>"}
```

His session token has to go in this JSON, because a SigV4 credential that contains a reference saves no session token.